**Did CyberAgent just order all its engineers to start using Claude Code? I assumed that's how a company gets AI agents adopted across the whole organization.**

No, at least not by the account given in the description of CyberAgent's Code with Claude session. That description says CyberAgent has driven the adoption of AI agents, with Claude Code among them, across the organization "without resorting to top-down mandates." The company is described as having preserved a culture where engineers choose for themselves. So the adoption is presented as organization-wide, but it was not achieved by orders handed down from above. Claude Code is named as one of the AI agents involved, and the claim covers AI agents more broadly.